**Four mistaken beliefs about shipping a Claude legal summarizer**

**"ROUGE tells me whether the summary used the right legal phrasing."**
ROUGE primarily focuses on recall. It compares Claude's summary with a reference summary written by an expert and measures their overlap, which makes it a tool for evaluating content coverage. The metric described in terms of similar phrases and terminology is BLEU.

**"BLEU is only for translation."**
Machine translation was its original purpose, but BLEU can be adapted for summarization tasks. It scores the precision of n-gram matches, meaning matching sequences of words, between the generated summary and reference summaries. When a lease summary scores higher on BLEU, its phrases and terms are closer to those in the reference.

**"Once lawyers have written the references, they have no further role in testing."**
Legal experts can also evaluate the quality of the summaries that Claude generates. The obstacle is scale, since expert review of a large set is expensive and time-consuming. For that reason, human evaluation is often limited to a few summaries and used as a validation check ahead of the production deployment.

**"It worked on our sample PDF, so ingestion is finished."**
A pipeline tested with PDF extraction, for instance with the Python `pypdf` library, has proven itself on one format. In production, documents sent for summarization through the Claude API might start out as PDFs, Word documents or text files, among other formats. List the file formats you expect to receive, and confirm that the data extraction pipeline can convert all of them.